`golden.json` is the file in which Meridian, the fictional consultancy in Claude Academy's Introduction to Evals course, keeps its labeled set, the eval cases whose expected answers a person has written down. The file has one record for each case. A record holds the case's id, its category and the expected answer for each field. The category is `typical`, `multi_project` or `missing_risk`.